A small Slack bot at a board-game publisher posts a daily number: how many Claude chats the team opened. Its author fetches activity events of every kind and throws most away with an `if` statement.

The Activity Feed in Claude's Compliance API, `GET /v1/compliance/activities`, has a filter for this. `activity_types[]` accepts activity-type strings, which are the names of event kinds, such as `claude_chat_created`. Passing `claude_chat_created` to `activity_types[]` replaces the bot's home-made filtering.

The key goes in the `x-api-key` header and needs `read:compliance_activities` or the read-only audit scope `read:org_audit`; otherwise the call returns a 403 `permission_error`. A Compliance Access Key (`sk-ant-api01-...`) created with `read:compliance_activities` works. So does a Console Admin API key (`sk-ant-admin01-...`) created while the Compliance API was enabled for the organization.